**An empty cap that may not mean unlimited**

Rafael writes cost reports for a hospitality group. His script found an empty value where a Claude spending cap should be and printed "unlimited", which may be wrong.

In the Claude API's beta organization endpoints, a spend limit object has type `spend_limit` and an ID of the form `spl_...`. It is a cap on metered spend for one scope (what the limit applies to) and one period. Its `amount` is a string in the minor unit of `currency`, the ISO 4217 code of the organization's billing currency; for USD, "50000" is $500.00. An `amount` of `null` means only that no numeric cap is configured at that scope. To learn whether a limit still applies, Rafael consults the effective report, `GET /spend_limits/effective`, before printing anything.